**Single-day activity summaries versus user activity in Python**

Single-day activity summaries for an organization arrive as `BetaAnalyticsSingleDayActivitySummary` items from GET /v1/organizations/analytics/summaries. User activity arrives as `BetaAnalyticsUserActivity` items from GET /v1/organizations/analytics/users. The Anthropic Python SDK delivers each kind in a `SyncPageCursor`. Code that needs the summaries calls the beta method `client.beta.organization.analytics.summaries.list(**params)`, and code that needs user activity calls `client.beta.organization.analytics.users.list(**params)`.

```python
client.beta.organization.analytics.users.list(**params)
# SyncPageCursor[BetaAnalyticsUserActivity]
client.beta.organization.analytics.summaries.list(**params)
# SyncPageCursor[BetaAnalyticsSingleDayActivitySummary]
```